Diego has half a dozen MCP servers connected in Claude Code and wants them all off while he chases an unrelated bug. He types `/mcp disable` in the terminal, and a screen opens in place of the shutdown he expected.

That is the behavior since Claude Code 2.1.335. In the terminal, `/mcp enable` and `/mcp disable` given with no server name open the MCP screen. To change every server, the word `all` has to be typed:

```
/mcp disable all
```

When the bug is fixed, he can turn every server back on the same way:

```
/mcp enable all
```

Leaving off both a name and `all` brings up the MCP screen, so a bare command does not switch every server at once.